**Isn't the schema supposed to stop made-up arguments? Claude sent `priority`, which I never defined.**

*My `send_reminder` tool on the Claude API has only `recipient` and `message`. I assumed nothing else could ever show up.*

That assumption doesn't hold for a tool defined without strict mode. When a tool call contains a parameter that doesn't exist in your schema, the likely cause is over-generation: the model produced more than the schema describes, and strict mode was not enabled on the tool.

Add `strict: true` to the `send_reminder` definition. One condition applies: the schema must be in strict mode's supported subset of JSON Schema. Check your schema against those limitations before you add the setting.